**Why a text-length estimate undercounts a Claude conversation**

A tempting shortcut for tracking context use on the Claude API is to add up the text stored in the conversation history. With thinking, the reasoning Claude does before answering, that sum comes out too low.

The cause is hidden thinking. A thinking block that a model keeps is counted at the length of the full reasoning, even when its `thinking` text is an empty string. One exchange on Claude Opus 5.5 shows the size of the gap. The opening request had 64 input tokens and 505 output tokens, and 163 of those output tokens were hidden thinking. An estimate that skipped them would carry forward 64 plus 342, or 406 tokens. The follow-up request had 583 input tokens, which exceeds 64 plus the entire 505.

Disabling thinking later does not guarantee a correction. Blocks from earlier turns can remain in context with thinking off and be billed as input.

Tool loops add to the undercount. In a turn that spans several requests, thinking from the turn's earlier requests occupies the window as billed input, outside `max_tokens`. Fresh thinking in the current request occupies the window as well, but it is output and does count toward `max_tokens`.

A bad estimate is not caught at the door. The API accepts a request whose input plus `max_tokens` is larger than the context window. If generation then reaches the limit, it halts and the response has a `stop_reason` of `model_context_window_exceeded`.

Token counting replaces the guess, because it measures a conversation before the conversation is sent. The application should still check `stop_reason` on each response so that a cut-off answer is recognized.